An outsourced accountant works for several companies and fears linking a payment in the wrong company's books. Later in the same session, a lookup fails with an "unknown field" error, and he asks what happens next.

The `tres-invoice-bill-matching` skill, part of the TRES Finance plugin for Claude Code, lists three TRES MCP tools that cover both cases. `get_viewer` supplies organization identity. The skill tells Claude to begin with it and say "You're connected to **{orgName}**.", which makes mistakes recoverable when someone has the wrong token.

The other two, `introspect` and `build_query`, are for schema discovery, because field names, enum values and argument shapes can drift. When a query or mutation errors with "unknown field" or "invalid enum", the skill tells Claude to call `introspect(<TypeName>)` or `build_query(<operationName>)` and adjust instead of guessing.